**`REFRESH_MARGIN_SECONDS = 600` decides how often your scheduler runs**

`REFRESH_MARGIN_SECONDS` is the point at which `refresh_connection(connection_id)`, in Anthropic's Python sample for Linked billing (Claude Platform OAuth, beta), starts contacting `auth.claude.com`. With more than 600 seconds left on the customer's access token, the function just returns the stored token and its expiry. Schedule it per customer more often than every 10 minutes so that a run lands inside the margin. The keyword-only `force=True` skips this check, though a connection on hold still raises an error.

```python
if not force and tokens.expires_at - time.time() > REFRESH_MARGIN_SECONDS:
    return tokens.access_token, tokens.expires_at
```